**`expected` is not always ground truth**

`expected` accompanies the input in most cases of an eval for a Claude-powered app, though not in all of them. The name suggests a correct answer, yet the field does not always contain one. Its contents are determined by the grading method, meaning the way each output gets scored. That method is decided first, and the field is then shaped to hold whatever the grader needs to read.